When to-dos have collected in a Trello Inbox, a user can hand the sorting to Claude with the request "Move everything in my Trello Inbox onto boards." The Claude marketplace shows this prompt as its example of cleaning up and triaging to-dos automatically. That use belongs to the Trello connector on Claude, listed at claude.com/marketplace/plugins/trello.